Before approving a new integration, an IT administrator likes to write down how many separate actions it offers and how they are organized. A product team has asked him to review the link between Claude and the platform where it keeps feedback, feature plans and specs.

The Productboard connector listing in the Claude marketplace names 24 tools, and their prefixes sort them into two groups. Thirteen have names beginning with `documents_`, such as `documents_create_document`, `documents_get_comments` and `documents_move_item`. Eleven have names beginning with `entities_`, such as `entities_get_entities`, `entities_hybrid_search` and `entities_list_portals`.

His inventory therefore reads 13 `documents_` tools plus 11 `entities_` tools, for 24 in total. He can add two notes from the same listing: a workspace admin needs to turn on MCP access first, and Claude sees only what the user can see in Productboard.